A grant writer at a nonprofit needs government statistics on a subject outside the economy. Before building her proposal around answers from Claude, she wants to know whether her subject is covered yet.

USAFacts describes the scope of its Government Data Connector for Claude this way: "We're starting with economic data and adding more government datasets over time." The example topics in the listing include unemployment, housing, inflation, federal spending and the national debt, and one suggested prompt asks how a state's population is changing.

Since USAFacts says the collection is growing, the way to settle her question is to check what is there now. The page at https://usafacts.org/claude-connector/ explains more about the connector and shows what data is currently available.